**Replacing an `sshHostAllowlist` entry from a bootstrap server or the admin console**

`sshHostAllowlist` lists the hosts that Claude Desktop permits for SSH remote sessions. When a bootstrap server or the Enterprise Admin Console delivers it, swap an entry in two stages. Add the new entry first and leave the old one in place. Once Claude Desktop has restarted on users' devices, take the old entry out. Claude Desktop 20.24353.0 and later can also accept the swap as a single change, provided nothing else that needs a restart changes with it.